**Briefing: Panorama's Reach, the Need It Cites and Its Goals**

Panorama builds Claude-powered AI tools for K-12 educators and runs Claude in Amazon Bedrock. This briefing draws on Anthropic's customer case study of the company.

**Reach**

- Panorama serves over 25% of the U.S. student population.
- Its AI platform has been implemented across 11 states.
- Boston Public Schools and Laguna Beach Unified are named as examples of districts that the Claude implementation has helped to transform student support as it expanded to those 11 states.

The first two figures measure different things. The 25% figure counts students served, while the 11-state figure describes where the AI platform has been implemented.

**Need**

John Kennedy, who was founder and CEO of Mesa before Panorama acquired it in 2023, gives a measure of the demand for support: "About 20% of students nationwide are now chronically absent, missing over 10% of school days, making coordinated support even more crucial." The case study says that the pandemic worsened the challenges districts face in supporting students.

**Goals**

Panorama's stated aim is to "increase capacity in K-12 education when it's most needed—reducing teacher burnout while enabling personalized learning experiences." It intends to do this by developing education-specific AI implementations. Kennedy also describes work meant to be passed between districts. He says Panorama is creating implementation models, based on real educational data, that districts can share, and that these establish clear pathways for responsible AI adoption. These statements describe aims and ongoing work, not measured results.